**Q: Our shopping agent built from Claude for commerce handles product search fine. Now the product team wants it to cover customer care as well. Do I have to regenerate the whole project?**

No, there is a command for extending an existing agent. In Claude Code, with the Claude for commerce plugin installed, run:

```text
/add-commerce-flow
```

The command adds one flow to your agent in three parts. It copies the flow's skill (in this blueprint, the shopping agent's skills load on demand and cover areas such as customer care), wires up the tools that the skill calls, and writes the first eval cases for the flow. `/scaffold-commerce-agent` is the command for creating an agent, while `/add-commerce-flow` grows one that already exists.